# Code review: a refresh routine for signing in with Claude

This Python routine refreshes tokens for an app that uses signing in with Claude (beta) as a public client, which authenticates with `client_id` only. `post_token`, `verify` and `user` are the app's own code.

```python
def refresh(user):
    while True:
        resp = post_token({
            "grant_type": "refresh_token",
            "refresh_token": user.refresh_token,
            "client_id": CLIENT_ID,
            "scope": "openid email profile",
        })
        if resp.ok:
            return verify(resp.json()["id_token"], alg=user.alg_at_sign_in)
```

**The new refresh token is thrown away.** Each response has a `refresh_token` that supersedes the one sent, and the old one gets no grace period. Save the new value before returning. As written, the next call resends a replaced token, which might end the newest tokens as well.

**Nothing serializes calls.** Only one refresh should be in flight at a time, so add a per-person lock.

**The loop retries every failure immediately.** Retrying with the same `refresh_token` is right for a missing response, a 429 or a 5xx, after a delay no shorter than any `retry-after` header asks for. An `invalid_grant` on such a retry means that the earlier attempt went through. Exit the loop and have the person sign in again.

**`scope` is hardcoded.** A refresh may name only scopes that the person approved, and a smaller set is allowed. This routine wants everything, so drop the parameter: that returns each approved scope still on for the app, even following a narrower refresh.

**The algorithm is remembered per user.** It belongs to the app. After a switch between ES256 and RS256 in the Claude Console takes effect, refreshed ID tokens use the new algorithm for earlier sign-ins too.